Tomás maintains the help center for a scheduling product. He notices that some people search "download my data" while the only relevant article says "export," and others look for the "home page" when the team calls it the dashboard.

Keyword guidance in the `/kb-article` skill, from the customer-support plugin in Anthropic's knowledge-work-plugins repository, addresses this mismatch when Claude drafts a knowledge base article. It says to include common synonyms, giving "delete/remove", "dashboard/home page" and "export/download" as examples. It also says to add alternate phrasings in the overview, so the same issue is addressed from different angles. Finally, the category and tags should match how customers think about the product. For Tomás, that means an article mentioning both export and download, filed under the product area customers would expect.